Reachability analysis, as recommended in Anthropic's "Zero Trust for AI Agents" guide, means evaluating the reachability of vulnerable code so that a team remediates the smallest set that actually matters. The guide says to combine it with continuous delivery pipelines that run regression tests on updates. With those tests in place, patches can be deployed quickly and with confidence that nothing has been broken.